A recording studio keeps a Mac mini next to its mixing desk and wants an agent to rename and tag audio stems there. The setup script dies on its first line, `mkdir /workspace`.

The studio is setting up a self-hosted worker for Claude Managed Agents, which is in beta (header `managed-agents-2026-04-01`). The worker is the process that runs the agent's tools on the studio's own machine. macOS mounts its root volume read-only, so `mkdir` cannot create `/workspace`. Pick a writable working directory instead, for example `workspace` inside the home directory:

```bash
mkdir ~/workspace
ant beta:worker poll --workdir ~/workspace
```

The command assumes `ANTHROPIC_ENVIRONMENT_ID` and `ANTHROPIC_ENVIRONMENT_KEY` are set. Because the directory differs from `/workspace`, update the agent's system prompt so Claude can locate skill files. One more macOS detail matters for the tagging commands: the worker's `bash` tool runs `/bin/bash`, which on macOS is the system Bash 3.2.